**Valid and invalid sources for approval records**

Approval records are the entries that an application consults before it allows a risky call in a Claude async tools setup on the Messages API, where slow tool results arrive after the call.

| Source of the entry | Acceptable? |
| --- | --- |
| The approver | Yes |
| The checking system itself | Yes |
| Anything that Claude sends | No |
| Text that a tool passes on | No |

The application refuses a deploy, refund or payment until these records show that the approval or check passed.